A calendar, a drive, or a person's accounts in the CRM can each be brought into a Slack channel request without other channel members gaining the ability to use them. If one colleague has Claude check their calendar in a channel, the others cannot put that calendar to work for requests of their own. This owner-only rule applies to personal connectors in Claude Tag (beta), as Anthropic described them on September 24, 2026.